Whether the input is a single recording that a user has just uploaded or a collection of calls already archived in S3, the goal is a text transcript. The first case is on-demand clip transcription, and the second is batch transcription of stored S3 call archives. Both appear among the high-level scenarios for Zoom AI Services Scribe given in the `scribe` skill, part of the partner-built Zoom plugin for Claude in the anthropics/knowledge-work-plugins GitHub repository.